A site reliability engineer takes over a machine from a colleague who tried several rule changes on one running agent environment. He wants to know which rules apply right now and whether each change took hold.

The machine runs the NVIDIA OpenShell quickstart for Claude Managed Agents (`anthropics/claude-quickstarts`), and OpenShell's command-line tool answers both questions on the host. With the session ID in `$session`, he finds the sandbox name and then inspects it:

```sh
sandbox=$(openshell sandbox list --selector "session=$session" --names)
openshell sandbox get "$sandbox" --policy-only
openshell policy list "$sandbox"
```

The `sandbox get` command with `--policy-only` shows the policy the sandbox has now. `policy list` shows its revisions and whether each one loaded. To see what else is available he runs `openshell policy --help`, which lists the set, update, get, list and delete subcommands.